**Leaving Claude Fable 5.1 does not escape the history check**

A harness that trims or rewrites past turns might assume that only Claude Fable 5.1 notices. Claude Opus 5.5 (observed 2026-09-23) and Claude Sonnet 5.5 (observed 2026-09-29) noticed as well on the Claude API. With an edited history ahead of a `thinking` block, both returned a `thinking_mismatch_allowed` entry when `prefix_mismatch_behavior` was left unset, dropped the block with reason `prefix_binding_mismatch` under `"drop_block"`, and rejected the request with a 400 under `"error"`. All three models apply one mechanism: the preserved-thinking prefix check.